**Q: I have a published Claude artifact made in a chat in August 2026 that holds our notes. Can I unpublish it for a while and add photos later?**

Neither plan will work as you hope. An artifact made in a chat before September 16, 2026 is a legacy artifact, and unpublishing a legacy artifact permanently deletes all of its stored data. Your notes would be gone for good.

Photos aren't supported either. Storage in a legacy artifact accepts text only, with no images, files, or binary data, and it's limited to 20 MB per artifact. The feature itself, storing data in artifacts, is available on Pro, Max, Ultra, Team, and Enterprise plans, on Claude on the web and Claude Desktop.